**What do I do with `encrypted_content` and `signature` on a compaction block?**

*I've been poking around in the compaction blocks that Claude's beta Messages API returns. The summary is readable, but there are two other string fields that mean nothing to me. Am I supposed to decode them or tidy them up before the next request?*

Do neither. A `compaction` block summarizes previous context, and you pass it from a response into later requests. Both fields that you found are optional, and both go back verbatim. `encrypted_content` is opaque metadata from the prior compaction, so it is meant to be round-tripped, not interpreted. `signature` is the block's signature, which you return exactly as you received it.

Store the strings as they arrived and copy them unmodified into the block in `messages`.